A junior equity analyst opens a valuation workbook and wants to know what the share price would be at a higher discount rate and a lower long-run growth rate. Half the grid is blank, and the filled cells look like rough adjustments of one base number.

Anthropic's dcf-model skill, part of its financial-services GitHub repository, guards against this. When Claude builds a discounted cash flow (DCF) model with the skill, it is told to put a formula in every cell of each sensitivity table, and each formula must recalculate the full DCF for that cell's particular pair of assumptions. Approximations, placeholder notes and empty cells are all rejected. The skill counts empty cells as an incomplete deliverable and notes that placeholder text forces the user to intervene by hand, so the model is not usable on delivery.